**If the Access Transparency log's past were swapped for a different version, which checks would catch it?**

*I assumed signature validation alone handled that.*

The signature does only half of the job. A checkpoint is the signed statement of the log's origin, size and root hash. Its signature by a key listed in Anthropic's published key fingerprints proves that the checkpoint came from Anthropic's log.

The second check is a consistency proof from the checkpoint you saved last time. It shows that the newer checkpoint is an append-only extension of your saved one, so nothing between them was removed or changed and the history you already observed only grew.

Your protection against a rewritten history comes from the checkpoints you keep, so store the last verified one durably. The transparency log is in beta and is read through the Compliance API.